Running the website for a bicycle retailer, Luis has plain HTML pages and no build tooling. He wants to add live shared browsing for customers by loading a script, and he needs its address and the name to call in code.

The customer-side CDN example in the zoom-cobrowse-sdk skill, from the partner-built Zoom plugin in anthropics/knowledge-work-plugins, loads the Zoom Cobrowse SDK from `https://us01-zcb.zoom.us/static/resource/sdk/${ZOOM_SDK_KEY}/js/2.13.2` under the global name `ZoomCobrowseSDK`. The SDK Key in the URL is public.

```javascript
const ZOOM_SDK_KEY = 'YOUR_SDK_KEY';

(function(r, a, b, f, c, d) {
  r[f] = r[f] || { init: function() { r.ZoomCobrowseSDKInitArgs = arguments }};
  var fragment = a.createDocumentFragment();
  function loadJs(url) {
    c = a.createElement(b);
    d = a.getElementsByTagName(b)[0];
    c["async"] = false;
    c.src = url;
    fragment.appendChild(c);
  }
  loadJs(`https://us01-zcb.zoom.us/static/resource/sdk/${ZOOM_SDK_KEY}/js/2.13.2`);
  d.parentNode.insertBefore(fragment, d);
})(window, document, "script", "ZoomCobrowseSDK");
```

Luis places this in a `<script type="module">` in the page head and substitutes his own SDK Key.